**Q: Our team runs Claude Code through Bedrock, and some people set effort as high as it goes. Can I put a ceiling on that?**

Yes. Claude Code 2.1.267, released September 9, 2026, added a setting named `maxEffortLevel` that caps the effort level. The cap was added for every provider, and Bedrock, Vertex and Foundry were named among them, so your Bedrock sessions are covered.

There are two places to put it: at the top level of your settings, or per model under `modelSettings` when you want the cap tied to a particular model. It sets a maximum and does not pin effort to one value, so users can still pick a lower level. Running `claude --version` shows whether an install has reached 2.1.267.